**How the Frontend Design plugin handles a request**

The Frontend Design plugin is Anthropic's plugin for generating frontend interfaces, kept in the `claude-plugins-official` GitHub repository. Its README explains what follows a frontend request such as "Design a settings panel with dark mode": "Claude will choose a clear aesthetic direction and implement production code with meticulous attention to detail." That statement has two parts, selecting a visual direction and writing the code, and it is made without reference to a specific Claude model version.